A subtitle vendor for streaming services is already on the Scale tier, and its backlog keeps bumping into the ceiling on queued bulk work. As a stopgap, an engineer holds jobs in a local database and feeds them in overnight.

Scale-tier limits for the Claude Message Batches API are 4,000 requests per minute and 500,000 batch requests (the individual parts of a Message Batch) in the processing queue. An organization that needs limits above Scale falls under the Custom tier and contacts sales through the Rate limits page of the Claude Console, at `platform.claude.com/spending/rate-limits`.

The route differs on Claude Platform on AWS and on Claude Models on Google Cloud (Anthropic managed). There, use **Request higher limits** on the same page, if that option is shown.